"User data" is not accepted as a description of what a feature processes; specific fields must be named, together with the data subjects, the purpose and whether any collection is new. Each purpose then needs a lawful basis, noted with a balancing test summary if it is legitimate interest or the method of obtaining consent if it is consent. Collection, storage, access, sharing under a named DPA, and retention complete the data flow. These requirements fill sections 1 to 3 of the default Privacy Impact Assessment template in pia-generation, a skill in Anthropic's privacy-legal plugin (claude-for-legal repository).